An attacker who compromises a single AI agent may end up reaching systems that this first agent has no direct access to. The route runs through other agents: when agents talk to each other, the trust between them gives the attacker a way to pivot from one to the next. Anthropic's guide "Zero Trust for AI Agents" identifies this risk with multi-agent coordination.